**Design note: a script that reports service account roles per workspace**

An administrator wants a report showing which role each service account holds in each workspace, and already has the IDs of both. The Claude API's beta organization API suits the job through its Get Service Account Workspace Member endpoint, whose membership record includes `workspace_role`, the account's role in the workspace queried (for example `workspace_admin`).

Columns for the report can come straight from the returned `BetaServiceAccountWorkspaceMember` object. The example 200 response has six fields: `workspace_id`, `service_account_id`, `workspace_role`, `implicit`, `created_by_actor_id`, and `type`, whose value is `"service_account_workspace_member"`.

The `implicit` column deserves to be kept. In the default workspace, a service account with no explicit membership still yields a record, flagged `implicit: true`. A service account that was explicitly added to the default workspace yields its explicit membership and assigned role instead. A report that dropped this flag would show both cases alike, and a reader could wrongly conclude that someone had added every listed account to the default workspace.

Archived items need their own handling, because they produce errors in place of records. The script should expect:

- 400 when the workspace is archived.
- 404 when the service account is archived.

Recording the status code in the affected row and moving on lets the report finish even when the input list contains archived workspaces or archived service accounts.